Before typing out a problem with her employer, a nanny pauses over the chat window of her workers' organization's AI tool. She asks a friend what happens to the words after she sends them.

For Ask Aya, which the National Domestic Workers Alliance (NDWA) built on Claude, privacy was the first design constraint. Laura Liibbe, NDWA's senior director of product, described four choices in a Q&A with Anthropic. NDWA has a zero data retention policy with Anthropic. As an organization, NDWA deletes user conversation data after seven days. It practices data minimization, which means it does not collect information it doesn't need, such as legal status. It also built admin role limitations into the foundation of the Ask Aya platform. Liibbe said NDWA explored privacy and security first, once its governance said yes to exploring AI.